**My beta Claude feature comes with a tool. What array type does `Tools` take?**

*C#, calling `client.Beta.Messages.Create`.*

Use `BetaToolUnion[]`. In the Anthropic C# SDK, the beta `MessageCreateParams` from `Anthropic.Models.Beta.Messages` accepts `Tools` next to `Model`, `MaxTokens`, `Betas` and `Messages`:

```csharp
var response = await client.Beta.Messages.Create(new MessageCreateParams
{
    Model = "claude-opus-5-6",
    MaxTokens = 4096,
    Betas = ["<beta-flag>"],
    Messages = [ new BetaUserMessageParam { Content = "..." } ],
    Tools = new BetaToolUnion[] { new BetaSomeTool { ... } },
});
```

Treat this as a template, since it will not compile until you fill it in. `BetaSomeTool` is a placeholder for the feature's actual beta tool class, such as `BetaAdvisorTool20260301` for the advisor tool. The `{ ... }` stands for that class's fields, and `<beta-flag>` stands for the feature's `anthropic-beta` flag.